Kwame, a site reliability engineer at an online retailer, has registered an outside key with his company's Claude API organization. He wants to check that entry against the system where the company manages its keys. The Claude API provides Validate External Key for this. It validates an external key config against the customer's KMS (key management service), which here means the retailer's own KMS:

```
POST /v1/organizations/external_keys/{external_key_id}/validate
```

The call uses **POST** and adds `/validate` after the config's ID. That suffix matters, because a **POST** to `/v1/organizations/external_keys/{external_key_id}` without it is Update External Key, which partially updates the config. Kwame substitutes his config's ID for `{external_key_id}` and sends the request.